**Q: Our offer letter says the role is exempt. How does Anthropic's claude-for-legal hiring-review skill decide whether that label holds?**

Step 2 of the hiring-review skill, in the employment-legal plugin, says the offer should state exempt or non-exempt and the role should support it. Claude is given three tests to check:

- **Salary basis:** is the person paid a fixed salary regardless of hours?
- **Salary level:** is the pay above the applicable federal and state thresholds?
- **Duties test:** does the role actually involve the exempt duties?

The label in the letter is not enough by itself. If the offer says exempt but the role description does not support the exempt duties, the skill tells Claude to flag it, giving the reason that "Misclassification is expensive."